A reporter writing about AI in Korean law offices wants to know what the lawyers themselves said, and whether the gains showed up in money as well as time.

Anthropic's case study on Law&Company reports survey results from users of SuperLawyer, Law&Company's AI legal assistant built on Claude. Of those users, 92.5% saved time, and 46.8% saved over 30 minutes per hour of work. On the cost side, 70% reported savings, and 30% noted a "meaningful reduction in costs." The reporter can show that time savings were more widely reported than cost savings, 92.5% against 70%, and should attribute all four numbers to the survey as presented in Anthropic's customer case study.